A sticky note on a platform engineer's monitor reads "retentionDays: 10". She wrote it during a rollback of the Kubernetes deployment of self-hosted Claude Managed Agents that powers a car-rental damage report tool. The deployment is now past 0.17.x, and more than her usual idle limit has passed since its last restore, so she wants old session files removed automatically again.

That removal is idle cleanup, controlled by `dispatcher.retentionDays`. She begins by copying session files worth saving, because sessions beyond the limit can lose their `/workspace` contents within minutes. Then she sets `dispatcher.retentionDays` to the recorded values in the running release's sandbox values files and applies them from that release's archive:

```bash
helm upgrade cma kubernetes/chart --namespace cma -f cma-values.yaml --wait
```

Each environment needs its own run, with its Helm release name, namespace and sandbox values file.